**Sealed Safety Data storage in the Claude Console**

**Sealed Safety Data storage** is the Claude Console setting that picks the customer-owned bucket for a workspace's Sealed Safety Data under Enterprise Frontier Safeguards (beta). To use it with a Google Cloud Storage bucket that has passed its test, open the workspace's Data retention page and select the **Enterprise Frontier Safeguards** card. Then select the bucket under **Sealed Safety Data storage** and save the workspace. If Anthropic refuses the bucket when you save, contact your Anthropic account team before you connect another bucket.